**Q: I keep seeing "MCP client" in Claude tutorials. Is that the thing my users log into?**

No, your users never touch it directly. In the Model Context Protocol (MCP), the client is a component that connects your application's server to MCP servers, the programs that offer tools. It works as a communication bridge: it is your access point to every tool a given MCP server provides.

Whenever your application needs outside functionality, such as reading data from GitHub through a GitHub MCP server, it goes through the MCP client. The client takes care of passing the messages back and forth and of the protocol details, so your own server code does not have to deal with them.